**Seems wasteful to touch `tunnel-client` when my edit only affects `mcp-proxy`. Can I skip it on our Docker Compose MCP tunnel (Claude Enterprise)?**

Don't skip it. Restarting the proxy by itself can cut open calls, so the two containers are created again as a pair. Make your edits in `config/`, then run this from the install's deployment directory:

```bash
docker compose stop tunnel-client &&
  docker compose up -d --force-recreate mcp-proxy tunnel-client &&
  sleep 5 && docker compose logs mcp-proxy
```

The tunnel client stops first: it takes no new requests and gives open calls up to 60 seconds to end. Both containers are then recreated, and the proxy's log is printed so you can look for `mcp-proxy listening`. The host takes no new requests until open calls end and the new tunnel client connects, unless you use the no-gap procedure.